# Listed versus real: two checks in the ai-governance-legal cold-start interview

The cold-start-interview skill of the ai-governance-legal plugin, in Anthropic's claude-for-legal repository, twice declines to trust an official list. One check concerns the plugin's own connectors. The other concerns shadow AI, meaning AI in use at a company beyond what was formally approved as AI.

| | Connector check | Shadow AI discovery |
|---|---|---|
| The official list | Connectors declared in `.mcp.json`, which are merely available | The company's approved tools |
| What it can miss | Whether a connector is actually responding, which is what connected means | Embedded, informally adopted and unknown vendor AI |
| How the gap is tested | A simple MCP call, such as a list or search | Checks with IT and direct questions to vendors |

On connectors, the skill allows Claude to report ✓ only after a successful test and never from configuration alone. When no probe is possible the mark is ⚪ "configured but not verified", with a one-line how-to. A missing connector gets ✗ "not found", along with its manual fallback and how to connect.

On shadow AI, the three blind spots differ in origin. Embedded AI arrives inside tools already approved, for example Zoom AI Companion, Gmail smart compose, Salesforce Einstein, Microsoft Copilot or Slack AI summaries, and many organizations never triaged these as AI. Informal adoption is employees using Perplexity, Claude, Gemini or ChatGPT without central approval. Unknown vendor AI hides in features such as HR screening, document classification or CRM scoring.

For informal adoption, the interview points the user to IT for SaaS spend, browser extension usage and DLP alerts. For vendors, it supplies the question: "Does your product use AI or machine learning for any feature we've enabled?"